A dynamic workflow review in Claude Managed Agents (beta) means reading the workflow that the agent wrote for a run and looking for faults in it. Two of the checks concern how phases, the stages of the workflow, connect to each other. The first looks for a phase that depends on a list that can be empty. The second looks for values that one phase returns but that no later phase uses or checks.